**Thread server storage: how long it lasts compared with the token**

Thread server storage is where a Claude API message thread keeps the complete blocks of a turn that uses Resumable Messages (beta header `resumption-2026-10-08`). The resumption token, which continues a paused turn, is the developer's to keep. The storage expires long before the token does. For that reason, the application should hold its own copy of the conversation and of the complete blocks in addition to the token.